A volunteer at a local history society is cataloguing donated documents whose file names say nothing useful. She wants to see what each file records about itself, such as who wrote it and what it is called. That information is the PDF's metadata, and Anthropic's `pdf` skill in the anthropics/skills repository reads it with the Python library pypdf.

```python
from pypdf import PdfReader

reader = PdfReader("document.pdf")
meta = reader.metadata
print(f"Title: {meta.title}")
print(f"Author: {meta.author}")
print(f"Subject: {meta.subject}")
print(f"Creator: {meta.creator}")
```

Once a file is opened with `PdfReader`, the metadata is available as `reader.metadata`. The skill's example reads four attributes from that object: `title`, `author`, `subject` and `creator`. The volunteer can run the same lines on each donated file and copy the four values into her catalogue.